Whether an earlier check ever completed decides which label you see after the server's setup blocks a risk detection check in self-hosted Claude Managed Agents. With a completed check behind it, the page displays **Failed**. Without one, it displays "Last check couldn't start". Read the server log to learn what stopped the check; a possible reason is that `inference.provider` is `gateway`.